A marketing agency's developer was handed one Developer API key scoped to the whole organization for a caption-writing tool. She uses an official Anthropic client SDK and assumes it fills in every header, but nothing in her code says which workspace the requests should run in.

With an organization-scoped Developer API key, the Claude API requires the `anthropic-workspace-id` header. Its value is the ID of the workspace in which the request runs:

```
anthropic-workspace-id: wrkspc_01AbCdEfGhJkLmNpQrStUvWx
```

The ID above is an example, and she substitutes her own workspace's ID. The client SDK sends the authentication, version and content-type headers for her, but this one it leaves to her, so she passes it herself. The same requirement holds for direct HTTP requests made with such a key.